The Models API on the Claude API exposes a per-model value, `capabilities.async_tools.supported`, that says whether the model supports async tools. Async tools let an application answer a slow tool call on the Messages API with a running result, meaning a `tool_result` block with `status: "running"`, and supply the outcome later. Only select models support them. Reading this value lets code check a model ahead of sending any request that depends on the feature. The check is defined for the Claude API, and other platforms have their own lists of supported models.